Stopping a batch from a shell, directly against `https://api.anthropic.com`, takes two values: the batch ID and an API key. No request body is sent, so the command sets the method with `-X POST` and passes `Content-Length: 0`. With the values stored in `MESSAGE_BATCH_ID` and `ANTHROPIC_API_KEY`, this curl command calls the Claude API's Cancel a Message Batch endpoint:

```bash
curl https://api.anthropic.com/v1/messages/batches/$MESSAGE_BATCH_ID/cancel \
    -X POST \
    -H 'Content-Length: 0' \
    -H 'anthropic-version: 2026-10-21' \
    -H "Authorization: Bearer $ANTHROPIC_API_KEY"
```